An administrator setting up a recurring code review plans two cron entries: one for the initial full pass and one for the shorter follow-ups. With `scheduled_review.py`, the script from the Claude Cookbook's scheduled repository reviewer (Python Claude Agent SDK), the choice is made for him by a session file named `.last_review_session`.

When that file is absent from the service directory, the directory the script runs from, the script reviews cold: nothing is resumed. When the file is present, the script resumes the previous Agent SDK session and starts from the findings already reported.

In the recipe's notebook, Python variables carried the session from the first run to the second. The script's `read_state` function holds that persistence instead. Resuming also needs the SDK's session transcript to survive between cycles, so the job belongs on a persistent host.